**Design note: status messages versus exact output in a Claude Sonnet 5.5 agent**

Our coding assistant on the Claude API needs two kinds of mid-turn communication: rough status lines and verbatim code snippets.

**Status lines come from progress updates.** These are notes the model writes before tool calls and returns as `thinking` blocks. On Claude Sonnet 5.5 we set thinking `type: "between_tools"`, which works without a beta header. Responses then have no reasoning blocks, and any `thinking` block with text is an update. We also render `text` blocks, because Claude Sonnet 5.5, like Claude Sonnet 5.6 and Claude Opus 5.6, leaves short remarks as `text` and uses updates only for notes beyond a sentence or two.

**Verbatim content goes through a tool.** What an update returns is a summary of the note, so it can't be trusted to reproduce code. We define a tool that sends the user a message, and the model calls it when exact text has to appear during a turn.

**Layout and history.** Summaries are normally one or two sentences, with no length to depend on, so the status area wraps. Update blocks stay in the history we send back, which gives the model the complete note behind each summary.

**Cost reports.** Measuring the visible summary would misstate usage. The complete note is counted in `usage.output_tokens`. It is excluded from `thinking_tokens`, so that figure says nothing about what updates cost.